**Q: Someone told me Hume AI's founder came from psychology, and that the company grew out of academic work on emotions. True?**

Yes. Alan Cowen did his PhD research in Psychology at Berkeley, where, according to Anthropic's Hume AI case study, he pioneered the use of AI to understand human emotions. The case study says his research revealed that traditional approaches missed over 80% of the information present in human expressions. Cowen recalled the state of the field like this: "About 15 years ago, people were interested in understanding expressive behavior, voice and facial expression, and were classifying it in a reductive way." He went on to found Hume AI in 2021.